The first message in a wedding-seating planner always succeeds, yet a later one fails with a 400 error saying "bound to a different conversation". Between turns, the app rebuilds its system prompt with the latest guest count and resends the whole history to Claude Sonnet 5.6, thinking blocks included.

That request fails the prefix check. When a thinking block is sent back, the Messages API verifies that nothing before it has changed: the system prompt, the tools, and every earlier message. On Claude Sonnet 5.6, this 400 error is the default result of a failed check.

The fix is an append-only conversation that leaves earlier content untouched. If an edit is unavoidable, the stopgap is the `thinking-binding-controls-2026-08-01` beta header with `prefix_mismatch_behavior` set to `"drop_block"` until the conversation ends, though dropping blocks can raise output tokens.